**An hour in, it turns out my Claude Managed Agent also needs our shared-library repo from GitHub. Can I add it to the session that's already running?**

Not to that session. GitHub repositories are attached for the lifetime of a Managed Agents session, so changing which ones are mounted means creating a new session. The new session can hold both, since multiple repositories are supported with one `resources` entry each. In Python:

```python
session = client.beta.sessions.create(
    agent=agent.id,
    environment_id=env_id,
    resources=[
        {"type": "github_repository", "url": "https://github.com/owner/service",
         "authorization_token": os.environ["GITHUB_TOKEN"]},
        {"type": "github_repository", "url": "https://github.com/owner/shared-lib",
         "authorization_token": os.environ["GITHUB_TOKEN"]},
    ],
)
```

Each entry carries its own `url` and `authorization_token`. List every repository the job might touch when you create the session.